**Q: My understanding is that Reddit Ads Optimizer – Automations.app can help me pick a campaign objective and sketch out a simple test. Correct?**

That's correct. The plugin, available in the Claude marketplace, includes the reddit-ads-objectives-experiments skill, which handles both parts. First, it chooses a Reddit Ads objective that is measurable. Second, it drafts a one-variable comparison, a test in which a single thing differs between the versions being compared. The comparison is a draft only: reddit-ads-objectives-experiments is one of the plugin's nine read-only skills, so it prepares the design of the experiment rather than launching it.